**The Claude Console says my OpenTelemetry destination received the test span. So setup's finished?**

One check remains: open your observability platform and confirm that a span named `anthropic.test` arrived there.

A destination is the saved record of your platform's OTLP endpoint and how the Claude API authenticates with it. Saving one in the Claude Console opens that destination's page, where **Send test** sends the `anthropic.test` span. The Console responds with a message, which says either that the destination received the span or how the delivery failed. You got the success message, so the final step happens in the observability platform itself, where you look for `anthropic.test` by name.